`ANTHROPIC_PROFILE` names the Anthropic profile that Claude Code writes during a keyless Console sign-in, which is the Claude Console sign-in without an API key in v2.1.242 or later. Claude Code writes the profile named by that variable, or your active profile, or `default`. There is one exception: if the profile it would write is a federation profile, Claude Code refuses the sign-in instead of overwriting the profile.